`cc-plugin-sec-default@builtin` is the id under which the Claude Code CLI builds in the `sec-default` plugin, and it is the only spelling the plugin reads when it looks up its options in the `pluginConfigs` key of managed settings. An earlier id, `sec-default@builtin`, survives in one case: when a host starts Claude Code with `--managed-settings`, the CLI also takes a restriction written under that older name.